Reading through a set of factory skills, a business analyst notices that the examples all use record names from a system his company does not run, and he asks where his own system's quirks are written down. His plant runs Infor M3, and the skills belong to the Claude for Manufacturing plugin. Oracle NetSuite is the worked example throughout those skills because it was the first ERP supported. The differences for Infor M3 are collected in one place, the plugin's `shared/erp-connectors.md` file, and the instruction in that file is to read it before any M3 pull. There he finds which M3 call corresponds to each NetSuite record the plugin reads, and which inputs M3 does not provide.